**Our MCP servers sit behind a Claude Enterprise MCP tunnel now, so can we drop auth on them and let the tunnel do the work?**

No. Three protections on your side remain your organization's responsibility. Require OAuth on each MCP server, because the tunnel doesn't authenticate to your servers. Limit each MCP server to the tools that its purpose requires. Restrict network access to both the proxy and the MCP servers. The network restriction matters because the proxy, which decrypts tunnel requests and forwards them to your servers, doesn't authenticate its caller: any process able to reach it can reach your MCP servers. Claude can also call a route on behalf of any member, so limits on who uses a server belong on that server.